Beatriz, a mobile developer, moved her app to a new testing tool last month, yet her project's instructions for Claude Code still describe the old one. She also wonders what has piled up in Claude Code's auto memory.

The `/memory` command in Claude Code covers both concerns from inside the session:

```
/memory
```

It does three things. It lets her edit `CLAUDE.md` files, the project guides that `/init` creates in starter form. It lets her enable or disable auto memory. It also lets her view auto memory entries.

Beatriz uses it first to correct the outdated testing instructions in `CLAUDE.md`. She then looks through the auto memory entries, and if she decides she would rather work without that feature, the same command disables it.